**Getting Claude's help to build a larger Claude Code plugin**

For a larger plugin, Claude can scaffold and check the work alongside the author. The author types `/plugin-dev:create-plugin`, adds a description of the desired plugin, and is guided through design, creation, and validation. The command depends on a plugin being installed first, one that brings skills and agents for writing skills, hooks, and MCP servers and for validating the result. That plugin is Anthropic's `plugin-dev`, found in the `claude-plugins-official` marketplace.